**Q: I shared a Claude conversation with my manager, and she says the diagram is missing. What does she need to see it?**

It depends on where the conversation took place. Custom visuals are the beta inline diagrams and charts that Claude generates. If you shared a Claude chat, the visual renders for the recipient only on web and desktop, and she must be logged in to view it. If the visual came from Cowork, it won't render for others via a share link, because Cowork sessions run locally. As an alternative, you can use Copy as image to take a static snapshot of the visual, or Download to save it as an .svg or .html file.